**What the `sessions` object counts in List User Activity**

The `sessions` object in `chat_cowork_unified_metrics`, from the Claude Enterprise Analytics API's List User Activity endpoint, changes under the session rule announced November 20, 2026. A session runs from Claude's first successful Bash command, file creation, or file edit in a chat on a UTC day until that day ends. Tool actions and file edits count in `sessions` during the session, so `action_count` and `file_edit_count` can be higher or lower. Skill and plugin use counts in `sessions` even on a day with no session. Artifact counts can move between `sessions` and the sibling `chat` object.